**Q: I've had Claude Code edit files I never meant it to touch during a multi-file change. How do I check what it intends to do before it starts?**

For any change touching more than two or three files, get a plan from Claude Code first. You can switch to Plan Mode, or just send this prompt:

```
Before changing anything, list the files you'll touch and what you'll do in each.
```

Read the list that comes back and correct it in plain English, for example:

```
skip legacy/, and don't touch the tests yet
```

Once the list matches what you want, let Claude execute. The plan costs a few hundred tokens, far less than reverting and regenerating a large diff that went wrong.